**Q: We have Macs, x64 PCs and some Arm Windows laptops. Does one download of the Claude Desktop readiness check cover them all?**

No. The readiness check, which tests whether a device can run the virtual machine that Claude Desktop uses for tasks, has five separate downloads: macOS (universal), Windows arm64, Windows x64, Linux arm64 and Linux x64. Your fleet needs these three:

```
https://claude.ai/api/desktop/darwin/universal/cowork-readiness-check/latest/redirect
https://claude.ai/api/desktop/win32/x64/cowork-readiness-check/latest/redirect
https://claude.ai/api/desktop/win32/arm64/cowork-readiness-check/latest/redirect
```

Open the downloaded program to run the check. A ready device reports **This computer is ready for Claude's workspace**. On Linux, where Claude Desktop is in beta, you run the downloaded file from a terminal instead, without `sudo`, and a ready device prints `Result: SUPPORTED`.